A driver asks a Claude-based insurance chatbot what coverage exists for an electric car. Claude can provide that answer only with the relevant coverage information in its context, so the developer has to plan how it gets there. Anthropic's customer support agent guide notes that this might call for an integration with retrieval-augmented generation, or RAG, though it presents that as a possibility and not as a fixed requirement.